A body of 1,500-2,000 words is the target length for SKILL.md in a Claude Code plugin skill. Staying within it means relocating detail: `references/api-reference.md` holds API references, `references/migration.md` holds migration guides, `references/advanced.md` holds advanced techniques, and `references/patterns.md` holds detailed patterns. The word target and the file names are given by the skill-development skill, which is part of the plugin-dev plugin in anthropics/claude-plugins-official.